**Commands to add the K-12 teacher skills to Claude Code?**

Three commands, run in this order, install the skills from anthropics/k12-teacher-skills:

```
git clone https://github.com/anthropics/k12-teacher-skills
claude plugin marketplace add ./k12-teacher-skills
claude plugin install k12-education@k12-teacher-skills
```

The first command clones the repository. The second adds the cloned `./k12-teacher-skills` folder as a plugin marketplace. The third installs the plugin from it. Watch the names in that last line: the plugin is called `k12-education`, while `k12-teacher-skills` comes after the `@`. These steps are for manual loading, and Claude for Teachers accounts skip them because the skills come installed.